Whether the container is up decides how to diagnose a Docker Compose MCP tunnel client in Claude Enterprise that won't connect. For a stopped container, the error is in the logs:

```bash
docker compose logs tunnel-client
```

For a running container, have the client test itself and then repair the failing check. That test is the `doctor` command, run like the logs command in the deployment directory:

```bash
docker compose exec tunnel-client /tunnel-client doctor --config /etc/tunnel-client/config.yaml
```